A draft supplied as a doc link, a file, or pasted text can be screened for incorrect facts or figures, indefensible claims or reasoning, missing context, and a tone unsuited to its readers. Every checklist question is applied in sequence, and each result is backed by the exact lines from the draft that determine it. Claude is asked to package this check as a reusable skill rather than a chat message in the sample QA-check prompt Anthropic published in its report on how people check Claude's work.